# Briefing: Rollback Handling in the Sample Deployment-Orchestrator Agent

**Subject.** The deployment-orchestrator is an example agent in `enterprise-devops`, the advanced sample Claude Code plugin in the plugin-structure skill of Anthropic's plugin-dev plugin. Rollback, meaning a return to the previous state after a failure, shows up in several parts of its file.

**Declared capability.** "Execute automated rollbacks" is one of five items in the frontmatter's `capabilities` list. The other four are planning and executing multi-stage deployments, coordinating service dependencies, monitoring deployment health and managing deployment approvals.

**Stated expertise.** Rollback automation is described as automatic rollback on failure detection. It stands beside deployment strategies (blue-green, canary, rolling updates), dependency management (service startup ordering, dependency injection), health monitoring (service health checks, metric validation) and approval workflows (multi-stage approval processes).

**Preparation.** Calculating the rollback strategy is the last step of the Planning phase, after the agent has analyzed deployment requirements, identified service dependencies and generated a deployment plan. The strategy exists before anything is deployed.

**Response.** The Rollback phase runs only if needed. In it the agent detects failure conditions, executes the rollback plan, restores the previous state and notifies stakeholders.

**Communication.** The agent sends updates through Slack and PagerDuty. Its Slack snippet announces the start of a deployment and attaches the deployment plan as `metadata`. The client is loaded through `${CLAUDE_PLUGIN_ROOT}`, the variable for portable plugin paths:

```javascript
const { SlackClient } = require('${CLAUDE_PLUGIN_ROOT}/lib/integrations/slack')
await SlackClient.notify({
  channel: '#deployments',
  message: 'Deployment started',
  metadata: deploymentPlan
})
```